An audit of an older codebase may turn up model IDs with version 4 in them and raise the question of which are still recommended. Five remain current and Active. Smaller limits, a 200K context window and 64K output, belong to `claude-haiku-4-5`. The larger limits of 1M context and 128K output belong to `claude-sonnet-4-6`, `claude-opus-4-6`, `claude-opus-4-7` and `claude-opus-4-8`. Together these are the current 4.x-generation Claude models.